**Drafting in the owner's own register**

Two business owners answering customers may write very differently, and a drafted reply should follow whichever style belongs to the person sending it. For a warm, chatty owner that means warmth, with punctuation quirks left intact; for a short, direct owner it means a brief and direct message. To get this right, Claude is instructed to begin by reading `../../../shared/voice-profile.md` and only afterwards to write the draft. The instruction is part of the ticket-deflector skill in Anthropic's small-business plugin, in the anthropics/knowledge-work-plugins repository.